Writing a report on his company's Slack configuration, a data analyst finds a field about where Claude's reply style comes from, and he wants to know what values to expect in it.

The field is `sources.reply_mode`, part of the read-only `sources` attribute on the `anthropic_beta_claude_tag_slack_workspace` resource in the Anthropic Terraform provider. A reply mode is how Claude takes part in a channel (`automatic`, `mention_only`, `always_awake` or `thread`), and only a channel can store one. The source is the channel when the channel stores a mode.

The other case depends on `include_inherited`, the option that returns the settings that apply, beyond those that are stored. With `include_inherited=true` and no stored mode, `sources.reply_mode` is `default`. The analyst labels those rows as having no stored reply mode.